**We've agreed that my credential should take over from the one named in a Claude Tag `credential_already_exists` error. What's the procedure?**

Compare the two credentials' types first; the existing one's ID is in `error.details.credential_id`. In the Claude Tag API (beta, Claude Enterprise organizations only) the path then splits:

- **Same type:** update the existing credential with your secret and settings, and send `null` for each optional field that you don't use.
- **Different type:** delete the existing credential, then resend your original request.

The second path carries more risk. You can't undo the deletion, and the resent request can still fail with a different error. Before either path, read the existing credential, because it might hold someone else's secret, which can't be restored.